A fitness app's coaching assistant normally has a handful of tools. For a pilot, the developer gives one conversation an additional tool that looks up gym class times. The new tool is there, but all the usual ones have disappeared from that conversation.

The pilot used `agent_with_overrides`, the Claude Managed Agents form that replaces parts of an agent's configuration for one session. Override values never merge with the agent's values. A `tools` override becomes the session's whole tool list, so sending only the addition leaves only the addition.

The override must list every tool the session should have. In the Python example below, `existing_tools` holds the agent's usual tool definitions and `class_times_tool` is the new one:

```python
session = client.beta.sessions.create(
    agent={
        "type": "agent_with_overrides",
        "id": agent.id,
        "tools": existing_tools + [class_times_tool],
    },
    environment_id=environment_id,
)
```

Values given for `mcp_servers` and `skills` replace in full too.